Mariana builds an internal tool for a logistics company and wants a helper agent that does nothing but check shipping-rate code. She has seen long lists of agent settings and assumes she must fill in a dozen before anything runs.

In the Claude Agent SDK, that helper is a subagent, a separate agent instance that the main agent spawns for a focused subtask. Its `AgentDefinition` needs just two strings. `description` says in natural language when to use the agent, and `prompt` is the system prompt that sets its role and behavior. Every other field, such as `tools` or `model`, is optional. In Python:

```python
from claude_agent_sdk import ClaudeAgentOptions, AgentDefinition

options = ClaudeAgentOptions(
    agents={
        "rate-checker": AgentDefinition(
            description="Checks shipping-rate code. Use for rate calculation reviews.",
            prompt="You review shipping-rate code and report errors.",
        ),
    },
)
```